`memorySyncIntervalMs` in TypeScript (Python: `memory_sync_interval`; Go: `MemorySyncInterval`) defines the shortest time that `EnvironmentWorker` leaves between two syncs of attached memory stores while a self-hosted Claude Managed Agents session (beta) runs. Its default is 15 seconds. No timer drives it: the worker checks the interval after each call to a tool that runs in your sandbox. A companion option, `memorySyncDeletions` (Python: `memory_sync_deletions`; Go: `MemorySyncDeletions`), determines whether a file the agent deletes locally is deleted from the store as well.